`onChatNewMessageNotify`, `onChatMsgDeleteNotification` and `onChatPrivilegeChanged` are the chat callbacks of the Zoom Video SDK delegate that the Zoom plugin's Linux `BotDelegate` example leaves as empty stubs. The command-channel callbacks get the same treatment: `onCommandReceived` takes a user and a `const zchar_t*`, while `onCommandChannelConnectResult` takes a `bool`.

```cpp
virtual void onChatNewMessageNotify(IZoomVideoSDKChatHelper*, IZoomVideoSDKChatMessage*) override {}
virtual void onChatMsgDeleteNotification(IZoomVideoSDKChatHelper*, const zchar_t*,
                                        ZoomVideoSDKChatMessageDeleteType) override {}
virtual void onChatPrivilegeChanged(IZoomVideoSDKChatHelper*, ZoomVideoSDKChatPrivilegeType) override {}
virtual void onCommandReceived(IZoomVideoSDKUser*, const zchar_t*) override {}
virtual void onCommandChannelConnectResult(bool) override {}
```